**Unexpected entries in my session's thread list**

*I disabled subagents and workflows on my Claude Managed Agents agent, yet the session lists threads besides the primary one. What are they?*

If the agent has an advisor enabled, check whether they are its consultations, since each one runs in its own platform-spawned thread. Two fields identify them. The `agent` field has type `advisor` and carries the advisor model you configured. With `"advisor": {"type": "enabled", "model": "claude-opus-5-6"}`, it reads:

```json
{"type": "advisor", "model": "claude-opus-5-6"}
```

The `parent_thread_id` field is set to the primary thread, which is the only thread able to consult the advisor. These threads terminate themselves when the consultation finishes, and each one's usage shows the tokens it consumed. Managed Agents is in beta.